**The On-Behalf-Of token in Zoom's Meeting SDK**

A bot built on Zoom's Meeting SDK authenticates the SDK with a JWT signature on every join, and it may also carry a token connected to a Zoom user. The bot-authentication reference in the Meeting SDK skill of the partner-built Zoom plugin for Claude (repository anthropics/knowledge-work-plugins) describes the newer of these user tokens, the OBF or On-Behalf-Of token, as a credential that ties the bot to one specific user who is present in the meeting. Zoom introduced it for accountability and transparency: it makes clear that an SDK app belongs to a particular person in the meeting.

The tie to a person shapes the token's behavior. The user who authorized it must be in the meeting, and if that user leaves, the bot is immediately disconnected. The older ZAK (Zoom Access Key) token works differently. It requires no user presence, and a bot holding one stays connected when the token's owner leaves.

Scope differs too. A ZAK token provides generic authentication and works for any meeting. An OBF token is valid for a specific meeting ID only and is attributed to a specific attending user. An app that uses OBF tokens therefore has to know which meetings each user has, and the reference says it must map users to their meetings. It names two ways to do so: calling the Zoom Meetings API at `GET /users/{userId}/meetings`, or integrating with a calendar and parsing meeting invites from Google Calendar or Outlook.

The reference dates the requirement precisely. For external meetings, a ZAK or OBF token was optional before February 23, 2026. Starting February 23, 2026, a bot joining an external meeting must present one of the two.